A study coordinator for a multi-site trial needs every clinic to measure the main outcome the same way, and she asks what the written plan must spell out. According to the clinical-trial-protocol skill in Anthropic's anthropics/healthcare repository, the primary endpoint measurement description in Section 8.1 names the endpoint and details the measurement procedure. It gives the instrument or scale with its name, range and clinically meaningful difference, plus a validation reference and domains for a validated scale. Timing refers to the Schedule of Activities. The text states who performs the assessment: a trained investigator, blinded assessor, central reader or participant self-report. Standardization covers training requirements, quality control procedures and, for devices, calibration. Data collection covers source documents and eCRF (electronic case report form) entry.